**Seeing a configuration change on a Managed Agents stream**

A change to a Managed Agents session's configuration (Claude API, beta), made with an UpdateSession request, applies starting with the next turn. If the request altered one field or more, the session stream reports it with an event that lists just those altered fields. A client should read a missing field as "not included in this update". The event that reports the change is the session updated event, whose schema name is `BetaManagedAgentsSessionUpdatedEvent`.